During a pre-upgrade check at a pharmacy-inventory startup, a developer requests the address that the sandbox manager uses to reach the agent server. The response is a redirect to a different hostname, left over from a domain change last year. The Kubernetes cluster runs release 0.16.0.

That redirect becomes a problem in newer releases of self-hosted Claude Managed Agents. The dispatcher, which manages sandboxes on Kubernetes, reaches the server at `ANTHROPIC_BASE_URL`, and the new dispatcher doesn't follow redirects. For upgrades from 0.16.0 or earlier, set the variable to the server's final address, the one the redirect points to.

Don't edit it on a live dispatcher, which can delete sessions' files if its address changes while it runs. Stop the dispatcher and its sandboxes first, leave the servers running, and confirm that reading a session through the final address returns `200`.